**Q: My loop prunes old messages and re-sorts the `tools` list before each Claude API call. I assumed `prompt-audit` was the `/claude-api` subcommand for cleaning this up. Is it?**

No, the one you want is `/claude-api preserved-thinking-migration`. It is the subcommand for code that edits, trims or reorders earlier messages, `system` or `tools` between calls, and both your pruning and your re-sorting fall in that category. `prompt-audit` addresses a different problem: prompt text with instructions that are dated, repeated or contradictory.

You may also reach it through `/claude-api latency-optimize`. If you say caching isn't working, or that you suspect the code changes earlier turns, it reads the loop and points to where the changes happen. It then offers `preserved-thinking-migration` once and, on a yes, continues with it in the same session.